Querying marketing, sales and finance metrics from hundreds of sources, and doing the analysis inside Claude, is the job of a plugin that links Claude to a user's data flows in Coupler.io. The data it opens up for analysis spans e-commerce, sales, financial and multi-channel marketing data, along with other business data. This plugin is listed in the Claude marketplace as Coupler.io.